**`NODE_EXTRA_CA_CERTS` for the Claude Desktop agent on macOS**

`NODE_EXTRA_CA_CERTS` points the agent, the Claude Code engine that runs sessions in Claude Desktop on 3P (third-party inference), at a PEM file of private CA certificates. It requires macOS and Claude Desktop 4.16336.0 or later. Use it if inference requests or remote MCP connections fail certificate verification even with the CA in the System keychain. Set it in the `env` block of Claude Code managed settings, here `/Library/Application Support/ClaudeCode/managed-settings.json`:

```json
{
  "env": {
    "NODE_EXTRA_CA_CERTS": "/Library/Application Support/ClaudeCode/corp-ca.pem"
  },
  "parentSettingsBehavior": "merge"
}
```

Quit and reopen Claude Desktop. The agent then trusts those CAs in the Claude tab and in local Code sessions.